PHP LSP, the Claude Code plugin for PHP code intelligence, has one stated prerequisite: Intelephense, the PHP language server that it integrates, must be installed globally. The plugin's listing in the Claude marketplace gives the npm command that performs this global installation:

```
npm install -g intelephense
```